A sales director at a company that makes fleet-tracking equipment has been told to grow business with cities and counties. Her team already uses Claude, and she wants to know whether anything in the Claude marketplace is made for people who sell to government buyers.

Pursuit is one such listing. It is a plugin in the Claude marketplace on claude.com, and its tagline reads "Find & Win Public Sector Opportunities Early". It is aimed at sellers and at go-to-market (GTM) teams whose customers are in the public sector, which matches her situation. The word "Early" reflects Pursuit's claim that it surfaces buying intent before a solicitation exists.

She can find the plugin at claude.com/marketplace/plugins/pursuit, where an "Add to Claude" link opens in a new tab.